The team behind a travel booking assistant runs on Claude Sonnet 4.6 and is building a spreadsheet to check, one row at a time, whether each tool and platform capability it depends on survives a move to the newer Sonnet model. For Claude Sonnet 5 (`claude-sonnet-5`), the availability question has a short answer: it supports the same set of tools and platform features as Claude Sonnet 4.6, with a single exception. Priority Tier is not available on Claude Sonnet 5.

If the assistant never relied on Priority Tier, every feature row carries over. If it does use Priority Tier on Claude Sonnet 4.6, the team must plan for its absence. Feature availability is separate from request behavior, which still needs review: on Claude Sonnet 5, manual extended thinking and non-default `temperature`, `top_p` or `top_k` values each return a 400 error.